**We've always done everything in the default workspace of the Claude Console, and now our newly approved Anthropic program won't work there. Are we doing something wrong?**

Possibly nothing, apart from the choice of workspace. Some programs don't allow assignment to the default Console workspace. The restriction holds for some programs and not all of them. If the default workspace isn't working with yours, assign a different workspace or create a new one. Whichever workspace you pick still has to meet the program's requirements, because a program applies only to API traffic from workspaces that do. An organization Admin can verify that in the workspace's Qualifications panel under "Manage," then "Programs."